**Skip all approvals** is a permission mode that administrators of Claude Desktop on 3P can make available to users for running tasks, in version 20.3155.0 or later. A task in this mode lets Claude use connectors, edit files, run shell commands, and open web pages without asking the user. No safety classifier reviews what Claude does, so the mode can put the organization's data at risk. The same mode also goes by the name bypass permissions mode.